**Smartsheet connector for Claude: overview**

The Smartsheet connector is an integration listed in the Claude marketplace on claude.com under the tagline "Analyze and manage Smartsheet data with Claude." It lets a user work with Smartsheet data by talking to Claude. The listing gives two examples of such requests: asking Claude to analyze project timelines, and asking it to create graphs that summarize the information in a sheet. Both are done through conversation.